Data files and documents are both supported file types for an agent in Claude Managed Agents (beta). The data file examples are `.csv`, `.json`, `.xml` and `.yaml`, and the document examples are `.txt` and `.md`. Both kinds can be mounted in the same session's sandbox by listing them in the `resources` array, as in this Python example:

```python
resources = [
    {"type": "file", "file_id": "file_abc123", "mount_path": "/data.csv"},
    {"type": "file", "file_id": "file_def456", "mount_path": "/notes.md"},
]
```